A hypertension researcher will judge his drug by the average drop in blood pressure after six months, and he needs to explain how many patients that requires. An outcome measured as a mean change is a continuous endpoint. The clinical-trial-protocol skill in Anthropic's anthropics/healthcare repository lists what Section 9.2 (Sample Size Determination) states for one, using the example "Mean change from baseline in systolic blood pressure at 6 months".

The protocol gives the expected mean difference between groups, citing 2-3 similar trials that informed it, and the common standard deviation, also based on similar trials. The statistical test is a two-sample t-test or ANCOVA (analysis of covariance) adjusting for baseline. Two-sided alpha is typically 0.05 and power typically 0.80. Allocation is 1:1 unless a different ratio is specified. The formula or software, the sample size per arm and the total follow.